**An organization returns 404 every day, or a 429 persists**

A 404 that recurs on each run means the Compliance API's Security posture endpoint does not serve that organization. Calls that are still failing once your paced retries run out, 429s included, say nothing about whether any control changed. The daily check gives both outcomes the same label: the organization was not read on this run. Only a 200 yields results, and the earliest 200's `evaluated_at` is what you record as the organization's first run.